Ten rulebook amendments were applied at a single gate after two translators' outputs were compared. Nine places where the rulebook was silent had been flagged, and 14 material differences sorted out as follows: 9 in the rulebook's favor, 2 in the native translation's favor, 2 defensible either way, and 1 wrong on both sides. That comparison was the Step 2 bakeoff during Run 1 (Python to TypeScript, toml 0.10.2) of the Claude Code Migration Kit.